# Where a Claude Tag channel's settings come from in Terraform

The Anthropic Terraform provider, which is public beta software, includes a data source called `anthropic_beta_claude_tag_slack_channels`. It lists the Claude Tag channels of one Slack workspace and returns them in a read-only list, `items`. Each item has a `settings` object holding setting values and a `sources` object that reports, setting by setting, the settings level each value comes from.

Two members of `sources` are built identically. The first, `items.sources.model`, identifies the level behind a channel's `model` value. The second, `items.sources.reply_mode`, does the same for `reply_mode`. Both are read-only, and both contain these six nested attributes:

- `default`
- `slack_channel`
- `slack_default`
- `slack_grid_channel`
- `slack_parent_channel`
- `slack_workspace`

The six differ in what they contain. The nested schemas of `default` and `slack_default` list no attributes at all, under either `model` or `reply_mode`. The remaining four, for the channel, grid channel, parent channel and workspace levels, each carry identifiers.

The `slack_channel` level is a simple case of the second kind. Under both `items.sources.model` and `items.sources.reply_mode` it has a single read-only string, `slack_channel_id`, which holds the channel's identifier. That value begins with `slch_`, the same prefix as the `id` of a channel item.

The optional `include_inherited` argument governs what `settings` holds. Set to `true`, it makes `settings` report what applies in each channel after the levels above it are taken into account, and every member of `sources` names the level a value comes from. When it is `false` or omitted, `settings` holds what each channel itself stores.